The spend limit error is what requests to Claude Models on Google Cloud (Anthropic managed) return after spending reaches a limit that you set yourself in the Claude Console, for the organization or for a workspace. Spend toward the limit is measured at list prices. Discounts haven't been subtracted from the amount that is compared with the limit.